Finding a lawyer to review a reply to a demand, charge or complaint starts with a regulator's referral service. In England & Wales that means the SRA or Bar Standards Board; in the US, the state bar; in Scotland, Northern Ireland, Ireland, Canada or Australia, the Law Society; otherwise, the local equivalent. This guidance for non-lawyers comes from the internal-investigation skill in the employment-legal plugin of Anthropic's claude-for-legal repository.